**Which Beautiful.ai MCP tools actually make something or export it?**

Six tools in the Claude marketplace listing for Beautiful.ai MCP, the connector that builds and edits presentations in the chat, have names beginning with `create_` or `export_`:

- `create_presentation`
- `create_slide`
- `create_upload_url`
- `create_public_link`
- `create_password_protected_link`
- `export_presentation`

By name, the first two concern decks and individual slides, `create_upload_url` concerns uploads, and two concern links, one public and one protected by a password. The single export tool is `export_presentation`; the listing says presentations can be exported to PDF or PowerPoint.